Hana leads enablement at a design agency. She'd like to learn whether skills reach staff mostly from one colleague to another or through team groups, and her survey on the question got few replies.

The Claude Compliance API has the data in `claude_skill_auto_enabled` activities from `GET /v1/compliance/activities`, which record a skill being turned on for a member automatically. For a skill turned on because it was shared, the activity can include:

- `shared_via`: "direct" if shared with the member themselves, "group" if shared with a group they belong to, or "unspecified".
- `shared_by_user_id`: the member who shared it.
- `shared_at`: the date-time when it was shared with the member or with their group.

Optional `skill_id`, `skill_name` and `skill_version` fields describe the skill that was turned on. Hana tallies `shared_via` per `skill_id`, keeping a separate count for entries without a value.